**Breaking down spend by Project**

*Can I see usage per claude.ai Project through the Python SDK? Tags would be even better, since we label Projects by team.*

Both arrived in version 2.20.0 of the Anthropic Python SDK, released on 2026-12-10. That version added filtering and grouping by claude.ai Project to the usage and cost reports, and it added filtering and grouping by Project tag to the same reports. It also added support for Project tags in the Admin API. For a per-team view, group the usage or cost report by Project tag; for a single Project, filter the report by that claude.ai Project. You need 2.20.0 or later of the Python SDK for these options.